**Questions and Answers: Claude in the Maintain Stage, and Where People Stay in Control**

*What problem is being solved?* Anthropic's article "The path to an AI-native SDLC" lists two common Maintain issues: urgent incidents wait for someone to respond, and new vulnerabilities are found between scans. It suggests a progression through Crawl, Walk (people approve) and Run (people set limits or policies).

*What starts an investigation at Walk?* A metric moving outside its normal range causes a script to start Claude with read-only access. Claude investigates and writes an intent.md.

*Who decides what happens next?* The service owner or on-call engineer does, choosing to fix the problem now, schedule it or dismiss it.

*How are vulnerabilities handled?* Claude Security (beta) scans code regularly, checks its own findings and suggests patches, which people review.

*What more can Claude do at Run?* For serious problems it can open a PR for review or start a pre-approved runbook. Claude Tag is the first to respond to incidents in Slack, while people guide it and authorize its actions.

*How does a team keep what it learned from an incident?* At Run it adds an eval, a test case defining a correct result, for each incident it fixes and each type of vulnerability it finds.

*How does Anthropic come to trust AI reviewers?* By the company's account, its new AI reviewers begin in shadow mode, and people approve their comments until they trust the reviewer. Claude Approvals (beta) has an observe-only mode that serves the same purpose.